`cloud_recording:read:meeting_transcript` is the granular OAuth scope for getting a Zoom meeting transcript, according to the granular scopes reference in the partner-built Zoom plugin of Anthropic's knowledge-work-plugins repository. Its counterpart, `cloud_recording:delete:meeting_transcript`, covers deleting a meeting or webinar transcript. Both are also listed with an `:admin` suffix, as `cloud_recording:read:meeting_transcript:admin` and `cloud_recording:delete:meeting_transcript:admin`. Neither one has a `:master` variant in the reference.